# Interface specification: a viewer for Compliance API session transcripts

This specification describes a review screen built on the Compliance API session endpoints, which are open to Claude Enterprise organizations and support eDiscovery (electronic discovery) exports and data loss prevention (DLP) enforcement.

**Requirement 1: one row per session.** A session is a single conversation with Claude. Opening a row shows the transcript in order, with a distinct style for each of its four elements: user prompts, assistant responses, tool calls, and tool results.

**Requirement 2: the user picker appears on the remote tab only.** The remote session list (sessions in the cloud) can be narrowed to chosen users. The picker is filled with user IDs from the List organization users endpoint. The local tab (sessions on users' machines) has no picker, because that list has no user filter. Both tabs open organization-wide, which requires no earlier lookup.

**Requirement 3: coverage badges follow `product_surface`.**

| Badge | Products |
| --- | --- |
| Stable | Cowork (local and remote), Claude Code, Claude for Microsoft 365 |
| Beta | `claude_science` (Claude Science desktop app), `claude_in_chrome`, `claude_tag`, `claude_projects`, `office_agents/google_docs`, `office_agents/google_sheets`, `office_agents/google_slides` |

**Requirement 4: an unsuffixed `office_agents` row reads "Office add-in, app not identified."** That value alone does not reveal the app. It can originate in Claude for Microsoft 365 or in the Claude add-ins for Google Docs, Google Sheets, and Google Slides. Since the first has stable coverage and the second has beta coverage, the viewer leaves the badge empty for these rows.